Custom OpenTelemetry collector export sends audit traces from Office agents, the Claude add-in for Excel, Word, PowerPoint and Outlook, to a collector your organization runs. It works in both deployment modes, but the depth differs. Claude.ai Enterprise (OAuth) organizations get the full audit trail, which includes user identity (`user.email`, `user.account_uuid`, `organization.id`), MCP server metadata and file upload records. Direct provider deployments, meaning those that authenticate through Amazon Bedrock, Google Vertex AI or a gateway, get only the core audit trail.